A volunteer reviewer named Tomás is reading a pull request (PR) to the Anthropic SDK for Java. He notices two things: one change goes against the project's written conventions, and the diff adds a public builder option that the author's summary never mentions. He wonders whether either deserves more than a passing remark.

Both do, according to REVIEW.md in anthropics/anthropic-sdk-java. A violation of the repository's `CLAUDE.md` is reported as Important, and the instruction adds "Quote the rule", so Tomás copies the exact wording from `CLAUDE.md` into his finding instead of paraphrasing it. The unmentioned option is a separate Important finding: the file lists "A new public name, parameter or option that the PR description does not list". These findings are reported alongside any functional bugs he finds.